**Q: We installed legal-builder-hub alongside our other claude-for-legal plugins. I assumed skill suggestions would now fire automatically after every task. Correct?**

Not by default. The related-skills-surfacer skill, which suggests community skills in the legal-builder-hub plugin, can run in two ways. You can invoke it directly, for example by asking "what else is out there for X?", or it can be wired into other plugins through a Stop hook. The hook pattern requires each sibling plugin to declare its own Stop hook that calls the skill, and that wiring is not in place by default. Without those hooks, you have to invoke the skill directly to get suggestions.